Marta is drafting the list of approved folders ahead of moving Claude Desktop from a cloud provider to Claude Enterprise. Her draft has a single line, `%OneDriveCommercial%`, and a colleague suggests adding everyone's home folder to be safe.

Both ideas are risky for `allowedWorkspaceFolders`, the key that limits which folders migrate. Before the configuration change, the list should cover the folders that hold users' work, but not a home folder.

It should include the Claude files folder: `~/Claude` by default, or `~/Documents/Claude` on older installs. Claude (third-party), meaning the app on the cloud provider, shows the location in **Settings > Desktop app** under **Storage folder**. Without it, sessions open without the project folders inside it.

A lone variable entry can fail completely. If that variable isn't set when Claude starts, Claude allows no folder, and the migration treats every folder as outside the list.